**I've shipped a Zoom Video SDK app on Windows where the SDK draws the video for me. I assume the Linux build works the same way?**

It doesn't. On Windows and Mac, the Canvas API gives you SDK-rendered video, but the Zoom Video SDK for Linux has no Canvas API at all, according to the video-sdk/linux skill of the Zoom plugin in Anthropic's knowledge-work-plugins repository. Your only route on Linux is the Raw Data Pipe, which delivers YUV420 video frames, and you must implement the rendering yourself. The skill marks this as critical gotcha #1 and covers it in `concepts/raw-data-vs-canvas.md`.